`api_keys.list` under `client.organization` accepts `limit`, `status` and `workspace_id` in the Python SDK for the Claude Admin API. The `workspace_id` filter has two consequences. Keys scoped to the organization are left out whichever workspace ID is given, and the default workspace's ID returns just the keys scoped to the default workspace. Omitting the filter yields every Developer API key that the credential can list, organization-scoped keys among them.

```python
client = anthropic.Anthropic()

api_keys = client.organization.api_keys.list(
    limit=10, status="active", workspace_id="wrkspc_01JwQvzr7rXLA5AGx3HKfFUJ"
)
```